**What does a file download return in the Anthropic Java SDK?**

*I figured every call gives back a parsed object like `Message` or `FileMetadata`. Which model class do I declare for a download?*

A download gives you a binary response instead of a model class. Some Claude API responses aren't necessarily parsed as JSON, and for those the Anthropic Java SDK defines methods that return `HttpResponse` from the `com.anthropic.core.http` package. Downloading a file is one of them:

```java
import com.anthropic.core.http.HttpResponse;

HttpResponse response = client.files().download("file_abc123");
```

In that call, `client` is an `AnthropicClient` and the string identifies the file. The content is available from `response.body()`, which you can copy to a file or transfer to an `OutputStream`.